**Q: New to Claude Code. Is a slash command just a saved prompt in a file, or do I have to write a program?**

A saved prompt is the right picture. The command-development skill in Anthropic's plugin-dev plugin defines slash commands as frequently used prompts written as Markdown files, which Claude executes during interactive sessions. The file contains a prompt, and Claude carries that prompt out when the command is invoked. The skill's simple example is plain Markdown text:

```markdown
Review this code for security vulnerabilities including:

- SQL injection
- XSS attacks
- Authentication bypass
- Insecure data handling
```

Beyond the Markdown format, the skill lists further key concepts: YAML frontmatter for configuration, dynamic arguments and file references, bash execution for context, and command organization and namespacing.